**Timing of `permission_prompt`, `idle_prompt`, and the elicitation dialogs**

`permission_prompt`, `idle_prompt`, `elicitation_dialog`, and `elicitation_url_dialog` are Claude Code `Notification` hook types that share their timing with desktop notifications. In terminal sessions they therefore fire only when you appear to be away from the terminal. A permission request or MCP elicitation that arrives while another dialog is on screen keeps the same six-second timing, counted from its arrival, so its notification can reach you while the request still waits behind the open dialog.